Removing the tunnel is the cleanup step for a Claude Enterprise MCP tunnel, which is created in claude.ai and lets your MCP servers be added there as connectors. It has one condition: do it only when you don't need the tunnel anymore. After you deploy the tunnel stack with Docker Compose and verify it with a tool call, leave the tunnel in place for as long as it is still needed.